**Page unconfirmed (On-Call Kit)**

"Page unconfirmed" is a rule in the ONCALL.md policy template of Anthropic's On-Call Kit. It covers the case where the page call returned success but the pager shows no incident within a short window, given in the template as the placeholder `{{2 min}}`. The page is then treated as page-failed, and the fallback path, the alternative alerting route the team chose during setup, is taken. Both are noted in `paging-log.md`.